`builtinBrowserSignInCodesEnabled` was added in Claude Desktop v20.10192.0 (2026-12-29) for third-party (3P) deployments. It was off by default and was not in the Enterprise Admin Console. When set to `true`, it let Claude find a one-time sign-in code in connected apps, such as email, and offer that code in the built-in browser. The user approved each code. Administrators should note that the code stayed in the chat and in its logs.